Archive a Credential belongs to the beta part of the Claude API. Its example requests, for `api.anthropic.com`, Claude Platform on AWS and Google Cloud (Anthropic managed), all send the same pair of headers along with `POST /v1/vaults/{vault_id}/credentials/{credential_id}/archive`. The beta header has the value `managed-agents-2026-04-01`, and the version header has the value `2026-10-21`. In curl they are written as follows:

```bash
-H 'anthropic-version: 2026-10-21' \
-H 'anthropic-beta: managed-agents-2026-04-01' \
```